Last month a review agent helped Kofi, a backend developer, fix a threading bug. Now he has asyncio code in another service and wonders whether a lesson about threads can help a brand-new conversation review different code.

Claude's memory tool (`memory_20250818`), which saves notes in files under `/memories`, is meant for this carry-over. In the Claude Cookbook memory tutorial (May 22, 2025), Claude Sonnet 4.6 first stored a pattern about shared mutable state, meaning data that concurrent tasks all modify, from a thread-based Python web scraper. A new conversation then asked it to review an asyncio API client, `memory_demo/sample_code/api_client_v1.py`. After reading its notes, Claude flagged these lines:

```python
self.error_count += 1
self.responses.append(result)
```

Claude called the race risk there "somewhat overstated" but still problematic, and it recommended returning data directly instead of accumulating it in instance variables.